**Q: All of our Claude usage is bought through a cloud provider, and we've never touched Anthropic's API directly. I assumed that setup could also host the "log in with Claude" app. Can it?**

It can't. The OAuth app for signing in with Claude (currently a beta feature) has to live in a Claude Console organization that is on the first-party Claude API, `api.anthropic.com`. When a cloud platform is your only route to Claude, create a separate organization on the Claude API and register the app in it.

Two details matter as you set that up. It must be a Claude Console organization and not a claude.ai one, and whoever creates the app needs the Admin role in it.